The "Give the AI the right context" lesson in AI Fluency for Scientists (beta), a Claude Academy course, uses a two-tab exercise. Learners open claude.ai in two browser tabs and ask the same question in each, giving more context in the second. When both tabs have finished, they put the two answers side by side and compare them to see how context changes Claude's output.